Ben, a recruiter, tried several Claude add-ons in Cowork during his first week and now wants to clear out the ones he never uses. Most of them he installed himself, but one arrived without his doing anything.

Those add-ons are plugins, packages that extend what Claude can do. To remove a plugin he installed, Ben opens it under **Customize > Plugins** and selects **Remove**. He repeats this for each one he no longer wants. The one that appeared by itself carries the label **This plugin is required by your organization**, and a plugin with that label can't be removed. On Team and Enterprise plans, administrators can require plugins for everyone in the organization, and those plugins install automatically, which explains how it got there.